A drug trial protocol has to state how much is given, by what route, how often and for how long. Amounts may be per kilogram or fixed in milligrams; weight-based calculation comes with a maximum body surface area (example wording: "BSA capped at 2.0 m²") and a rounding rule. Routes include IV, PO, SC and IM, schedules include QD (once daily), BID (twice daily) and Q3W (every 3 weeks), and duration is defined through cycle length and cycle count. These are the Section 6.1 dosing instructions in `references/03-protocol-intervention.md`, the Step 3 subskill of the clinical-trial-protocol skill in anthropics/healthcare.